Notifications about transcription jobs reach a sales software startup's server, but its signature check rejects every one. The junior engineer who wrote the handler cannot see the mistake.

These notifications are Zoom Scribe webhooks. According to the Scribe troubleshooting guide "Common Drift and Breaks" in the partner-built Zoom plugin of anthropics/knowledge-work-plugins, the current sample pattern for verification uses two headers together with HMAC-SHA256 and a `sha256=` prefix:

```
x-zm-signature
x-zm-request-timestamp
```

If verification fails, the guide names three things to confirm. The raw body must be captured before JSON parsing. The timestamp header must be included in the signed string. The shared secret must match the job notification config.

The engineer reviews where the framework parses JSON, checks that the `x-zm-request-timestamp` value goes into the signed string, and compares the secret with the one configured for job notifications.